Long setup questionnaires make Omar, a security analyst building his first agent, lose track of what he has answered. He is curious whether Claude will hand him five questions at once. With the `/new-sdk-app` command from the Agent SDK Development Plugin (agent-sdk-dev) in anthropics/claude-plugins-official, which creates Claude Agent SDK applications, the instruction is the opposite.

The command says "ASK QUESTIONS ONE AT A TIME" and tells Claude not to ask multiple questions in a single response. Claude is to begin with only the first requirement question, "Would you like to use TypeScript or Python?", and wait for the user's answer before proceeding to the next. The stated reason is that this makes it easier for the user to respond. The command also tells Claude to make the experience interactive and educational.